Prices from multiple booking sites, photos, key accommodation details and links to learn more all accompany the hotel options that a user gets after supplying the details of a trip. Those options are tailored to what the user provided. They come from the trivago MCP server, which the Claude marketplace on claude.com lists under the name Trivago.